Rotating a customer-managed encryption key (CMEK) means changing the key material within the same key. You perform the rotation in your own key management service (KMS), on whatever schedule you choose, and nothing has to be done in Claude. The action leaves nothing to undo. After a rotation, keep the earlier versions of the key enabled in the KMS.